**`plain: true` and bracketed buttons in the Claude Code terminal**

`plain: true` changes how a Claude Code mod's `Button` draws in the terminal, and it makes the hotkey (the one key that presses the button) visible, as in `1: One`. The default style has brackets, as in `[ Add one ]`, and shows no hotkey. In JavaScript, with callbacks defined by the mod:

```javascript
Button({ label: 'One', hotkey: '1', plain: true, onPress: showOne }) // 1: One
Button({ label: 'Add one', hotkey: 'a', onPress: addOne })           // [ Add one ]
```

With a bracketed button, name the key in the label so the user knows what to press.